A product engineer at a customer-research firm, Amara, is wiring up a button that transcribes a single uploaded interview. She needs to know which fields she must send and which settings she can adjust.

The Scribe skill in the partner-built Zoom plugin describes the request for Zoom Scribe's fast mode, the synchronous mode called with `POST /transcribe`. Two fields are required: `file` and `config`. The skill lists these common config options:

- `language`
- `word_time_offsets`
- `channel_separation`
- `timestamps`
- `output_format`
- `profanity_filter`
- `diarization`

Amara's request therefore carries the interview in `file` and always includes `config`, where she can set whichever of those common options her feature uses. Fast mode then answers with immediate JSON in the same request.